Account creation, account takeover, payments, merchant risk and ongoing investigations are the five areas in which fraud teams use intelligence from Trustfull. That claim comes from Trustfull's own listing on the Claude marketplace. The intelligence in question consists of fraud signals that the Trustfull platform draws from phone numbers, email addresses and IP addresses.